**We have a streaming parser written for the first-party Claude API and another written for Bedrock's InvokeModel. Which wire format does Claude Platform on AWS match?**

It matches the first. Claude Platform on AWS streams with SSE (server-sent events), the same as the Claude API.

The two Amazon Bedrock integrations differ from each other here. `bedrock-mantle` also streams with SSE, so a migration from it keeps the streaming format. `bedrock-runtime`, home of the InvokeModel and Converse APIs, streams with AWS EventStream. Code that decodes EventStream has to give way to SSE handling when that traffic moves to Claude Platform on AWS, which makes your Claude API parser the one to build on.